**The `/agents` wizard was removed from Claude Code**

The `/agents` wizard was removed in Claude Code 2.1.198. Two routes replace it for working with subagents. A user can ask Claude to create or manage them, or can edit the files in this directory directly:

```
.claude/agents/
```

Instructions that tell a user to open the wizard with `/agents` describe versions before 2.1.198.